A collector that accepts only gRPC cannot receive telemetry from the Claude add-ins for Excel, PowerPoint, Word, and Outlook, since constraints of the Office WebView rule that transport out. Your OpenTelemetry collector instead needs to accept two HTTP paths under its base URL: `/v1/traces` for spans and `/v1/logs` for log records. Claude for M365 appends those paths to the address you configure and delivers the data over OTLP/HTTP.